With `{"type": "thread"}` as its `reply_mode`, a Slack channel gets a Claude Tag session in a thread beneath each new top-level message that a workspace member posts. The rule has exceptions, since some messages don't start a session. The mode might also be unavailable to an organization. It is set through the Claude Tag API, which is in beta and offered only to Claude Enterprise organizations.